# Glossary: the vocabulary of a model × effort cost search for Claude apps

These terms describe an eval-driven search for the cheapest Claude configuration that keeps quality at or above a registered floor. The search uses a grid with model tiers as rows and effort levels as columns, rising to the right.

**Cell.** One pairing of a tier and an effort level.

**Entry cell.** The first probe: the highest cost-plausible new-generation tier at low effort.

**Extension.** The frontier tier's low-effort cell. It sits above the grid and is probed only after a fail.

**Round-0 diagnostic.** The old model at low effort, which sits below the grid.

**Incumbent.** The most recently promoted passing cell. Its cost is written c*.

**Overlap probe.** The walk's only branch. When tier k fails and then passes at higher effort, cells on tier k-1 that project under c* may still be run. The comparison sets a smaller model working hard against a smarter one barely trying.

**Extension trigger.** The walk's only upward move, leading from the top row to the extension.

**Billing texture.** The basis for projecting a cell's cost: the tier's token prices multiplied by a measured token profile taken at the candidate's own effort level. A low-effort candidate uses the profile banked from a low-effort cell. Priors alone are never an acceptable basis.

**Pruned cell.** A cell set aside because its projected cost is not under c*. Pruning defers the cell and does not delete it, so it returns to the search if projections recalibrate.

**Stop condition.** Two things must be true together: no unprobed cell projects under c*, and the extension trigger is quiet. The incumbent is then the answer.